Someone who talks to Claude in voice mode or dictates prompts, and who wants to help make those features better, can contribute the audio itself to Anthropic. No recordings are shared until that person opts in, because sharing starts out switched off. The choice is made in Claude for iOS or Android on a Free, Pro, Max, or Ultra plan, where the setting is labeled "Allow us to use your voice data."